`unsupported_region` is a value of `error.details.error_code` that the Admin API can return when you register a Google Cloud External Storage, Anthropic's record of a bucket for Enterprise Frontier Safeguards (beta) customer-owned storage. The remedy is to set `provider_config.region` to `us-east5` or to another region that the **Connect storage** dialog in the Claude Console lists. That field accepts one supported region only, so dual-region and multi-region locations are excluded.